# Why Claude Fable 5.2 and Claude Opus 5.6 Charge the Same for a Cache Read

Two Claude models can differ by a factor of two in most of their prices and still charge the same for one kind of token. Claude Fable 5.2 and Claude Opus 5.6 show how.

Anthropic quotes every rate in US dollars per MTok, meaning per million tokens, so $5 / MTok is $5 for each million tokens. Five rates apply to each model. Base input and output tokens have one each. The prompt cache accounts for the other three: writing a prompt prefix to the 5-minute cache, writing one to the 1-hour cache, and reading one back. The read is listed as "cache hits and refreshes", since reading a prefix also refreshes it.

| Rate per MTok | Claude Fable 5.2 | Claude Opus 5.6 and 5.5 |
| :-- | :-- | :-- |
| Base input | $8 | $4 |
| 5-minute cache write | $10 | $5 |
| 1-hour cache write | $16 | $8 |
| Cache hit or refresh | $0.20 | $0.20 |
| Output | $40 | $20 |

Claude Mythos 5.2, a limited-availability model, shares the Fable 5.2 column.

The matching row comes from a multiplier on the base input price that varies by model. Claude Fable 5.2, Claude Mythos 5.2, Claude Fable 5.1 and Claude Mythos 5.1 use 0.025x, and $8 × 0.025 is $0.20. Claude Opus 5.6, Claude Opus 5.5, Claude Sonnet 5.6 and Claude Sonnet 5.5 use 0.05x, and $4 × 0.05 is also $0.20. Every other Claude model reads from the cache at the standard 0.1x, so a cost estimate has to look up the multiplier for the specific model being called.